**Q: I read one of our older federation rules with the Anthropic Terraform provider and the list of workspaces came back empty. Why would that happen?**

On the `anthropic_federation_rule` data source, `workspace_ids` is a read-only list of strings holding the tagged IDs of the workspaces the rule is enabled for. It may be empty for older rules that only carry the legacy `workspace_id` binding, which fits what you describe. A federation rule is the authorization rule binding an external OIDC identity to Anthropic, and `workspace_id` in the singular is its legacy tie to a workspace.

Check `applies_to_all_workspaces` as well. When that boolean is true, the rule is enabled for every workspace in the organization and `workspace_ids` is ignored at exchange time, whatever it contains.